Claude Code won't read a project MCP configuration larger than 2 MiB (2097152 bytes), nor one that is something other than a regular file. The check applies to `.mcp.json` in the current directory when a command like `claude mcp remove`, or `claude mcp add` or `claude mcp add-json` with `--scope project`, needs it. Look at what occupies that path, then delete it or swap in a normal JSON file in the project-scope format before trying again. The error shown in this case starts with "Can't read .mcp.json".